`*.claudemcpcontent.com` is the `Origin` pattern to allow so that requests from an MCP App in Claude succeed on iOS. Configure the infrastructure to accept requests whose `Origin` matches it and to return a corresponding `Access-Control-Allow-Origin` header. The pattern also matches the MCP Apps of other connectors, which can then read the responses. For that reason, don't return `Access-Control-Allow-Credentials`, and use the pattern only for these two cases:

* Public files
* An API that requires a token that the app adds to each request, and that returns `Cache-Control: no-store`